Appending a secret to the URL gets it rejected by `auth.claude.com`, and wrapping it in an HTTP Basic `Authorization` header leaves it unread, with the added risk that the PAR (pushed authorization request) endpoint turns the call away. In the Claude Platform OAuth beta, only the body works. A confidential client that authenticates with a secret omits `client_assertion_type` and `client_assertion` and sends the body parameter `client_secret`:

```text
client_id=YOUR_CLIENT_ID&client_secret=YOUR_CLIENT_SECRET
```